The SDK Upgrade Workflow, a reference in the partner-built Zoom plugin for Claude (anthropics/knowledge-work-plugins repository), lists three situations in which it should be used. The first is a customer whose Zoom SDK integration is multiple versions behind. The second is when breaking changes may exist between the current version and the latest. The third is when a defensible, version-by-version upgrade plan is needed.